**Which option in the Claude Console do I pick for a SPIFFE workload, and can I script the setup instead of clicking through it?**

Pick **Custom OIDC**. Open the Workload identity page at `platform.claude.com/keys/workload-identity`, click **Connect workload**, and select that option. It sets up Workload Identity Federation, which lets a workload exchange its SPIFFE identity token (a JWT-SVID) for a Claude API access token.

The wizard creates three resources for you. It registers the federation issuer, which tells Anthropic where the signing keys come from. It creates a service account, and it creates a federation rule that maps matching tokens to that account.

Scripting is possible as well: the values that you would type into the wizard can be sent to the Admin API instead.